**Can the network-failure clause go last?**

In the Anthropic Python SDK it can. The class for network failures is a sibling of `APIStatusError`, so this ending works for Claude API calls:

```python
except anthropic.APIStatusError as e:
    print(e.status_code, e.message)
except anthropic.APIConnectionError as e:
    ...
```

The TypeScript SDK needs a different ending. Its general class, `APIError`, is the parent of the network class, so the `instanceof` checks run `NotFoundError`, then `RateLimitError`, then `APIConnectionError`, with `APIError` in final position.